**One model, three strings: addressing Claude Opus 5**

A model ID is the string that tells a platform which Claude model to run. Claude Opus 5 is offered on seven platforms, and three strings cover all of them.

The unprefixed form, `claude-opus-5`, serves five platforms:

- the Claude API
- Claude Platform on AWS
- Microsoft Foundry
- Claude Models on Google Cloud (Google managed)
- Claude Models on Google Cloud (Anthropic managed)

The other two strings belong to Amazon Bedrock, where the ID carries a prefix. Amazon Bedrock uses `anthropic.claude-opus-5`, and Amazon Bedrock (bedrock-runtime) uses `global.anthropic.claude-opus-5`. The dividing line is therefore Bedrock rather than Amazon as a company: Claude Platform on AWS has AWS in its name but takes the plain ID.

Whichever string an application holds, it points to a model whose lifecycle status is Active (legacy). "Active" reflects that Claude Opus 5 is still available, and "legacy" reflects that a newer Opus model has become the current one. Claude Opus 5 was released on July 24, 2026, and its retirement will come not sooner than July 24, 2027. That second date is the earliest possible retirement, not a scheduled shutdown day.

An ID names a model without describing what the model can do. For that, the Models API lets a program query limits and capabilities directly, for Claude Opus 5 as for other Claude models, so the values need not be copied by hand into the application.